Starting her first rotation in a cancer genomics group, Mei had a blank laptop and a single-cell integration project due in a month. She asked which releases of the analysis packages she should install so that she was not working with something too old.

The project used scvi-tools, and the scvi-tools troubleshooting guide in Anthropic's bio-research plugin gave recommended versions as of late 2024:

```
scvi-tools>=1.0.0
scanpy>=1.9.0
anndata>=0.9.0
torch>=2.0.0
```

Each line is a minimum, since `>=` means that version or later. The list called for scvi-tools from 1.0.0, scanpy from 1.9.0, anndata from 0.9.0 and torch from 2.0.0. The scvi-tools minimum put Mei on the 1.x API, which the guide calls current and which sets up data with `scvi.model.SCVI.setup_anndata(adata, ...)`. She wrote the four lines in her project notes along with their date, late 2024.